**Claude Code in the Support and scale stage**

Claude Code, Anthropic's coding agent, assists in Support and scale, the fifth and last stage of the software development lifecycle, which follows Discover, Design, Build and Deploy. Three kinds of work fall under this stage. Claude Code helps debug errors, it helps carry out large-scale refactors, and it helps monitor usage and performance. This is the part of its range that deals with maintaining production code after it has shipped.